The MCP Contributor Ladder is the document that defines contributor roles in the Model Context Protocol (MCP) project. It covers six roles: Contributor, Member, Maintainer, Core Maintainer, Lead Maintainer and Community Moderator. For each role it states what a person needs to hold it and what access it grants, and it explains how people move from one role to another. SEP-2148, a Specification Enhancement Proposal (SEP), adopted the ladder, and later changes to it go through a Process SEP.